**verifyWebhook in build-zoom-team-chat-app**

`verifyWebhook` is the signature check shown in the build-zoom-team-chat-app skill, part of the partner-built Zoom plugin in Anthropic's knowledge-work-plugins repository. It builds a string from `v0`, the `x-zm-request-timestamp` header and the JSON-stringified request body, separated by colons. It computes the HMAC-SHA256 hex digest of that string, keyed with the `ZOOM_VERIFICATION_TOKEN` environment variable. The request is accepted only if its `x-zm-signature` header equals `v0=` followed by the digest.

```javascript
function verifyWebhook(req) {
  const message = `v0:${req.headers['x-zm-request-timestamp']}:${JSON.stringify(req.body)}`;
  const hash = crypto.createHmac('sha256', process.env.ZOOM_VERIFICATION_TOKEN)
    .update(message)
    .digest('hex');
  return req.headers['x-zm-signature'] === `v0=${hash}`;
}
```